# Built-in Limits of Cross-Session Messaging in Claude Code

Cross-session messaging lets Claude deliver a message from one of your Claude Code sessions to another. It requires Claude Code v2.1.224 or later on macOS and Linux, including Linux inside WSL 2, and v2.1.234 or later on native Windows. Two kinds of constraints govern it. Availability gaps depend on platform and provider and decide whether a session can message at all, and which sessions it can reach. Limitations are properties of the messaging channel itself, so they apply wherever the feature runs. They are plain-text-only content, a message size cap, burst refusal, loop throttling, and reply chains that pause or get cut off.

## What a message can hold

Claude sends only plain text across sessions. A message is text that one Claude writes to another, never the sender's conversation history or files. The structured protocol messages that agent teams use stay within a team and do not cross into separate sessions.

Size is bounded for sessions on the same machine. Once a message's serialized form passes about a million characters, Claude Code refuses it. The refusal names the exact sizes, and nothing reaches the receiving session, not even a partial message.

## What the receiver accepts

The receiving session applies three throttles against message loops, in which sessions keep answering each other:

- It rate-limits repeated messages per sender.
- It drops identical repeats that arrive within a short window.
- It queues at most 50 accepted messages for Claude to read.

Switching providers does not lift any of these limits. Same-machine messaging on Amazon Bedrock, Claude Platform on AWS, Google Cloud's Agent Platform or Microsoft Foundry, which needs v2.1.248 or later, is subject to the same size cap and throttling as on any other provider.